On the status board of a food-delivery startup, one tile is still empty: "latest thing that happened in our Claude organization." The developer filling it needs a single event, the newest one, from a shell script.

The Activity Feed of the Compliance API, available to Claude Enterprise and Claude Console customers, supplies it. This cURL call returns the most recent activity event in the organization:

```bash
curl --fail-with-body -sS \
  "https://api.anthropic.com/v1/compliance/activities?limit=1" \
  -H "x-api-key: $ANTHROPIC_COMPLIANCE_ACCESS_KEY" \
  -H "anthropic-version: 2026-10-21"
```

Any key with the `read:compliance_activities` scope can make this call. The key travels in `x-api-key`, here read from an environment variable, and `anthropic-version` is set to an available version, `2026-10-21`. The event arrives inside the `data` array of the JSON response, so the script reads the record from there to fill the tile.